Auto memory in Claude Code is a set of notes that Claude writes itself. It stores learnings and patterns: your preferences, the corrections you give Claude, and project context that Claude can't derive from the code. It lets Claude learn from corrections with no manual effort on your part. Its scope is one repository, shared across that repository's worktrees. Subagents can maintain their own auto memory as well.